A logistics company is building a dispatch assistant and wants to run the agent server on its own infrastructure. The platform engineer opens the Claude Platform page about file uploads for such a server and finds a note about requesting access.

The product is self-hosted Claude Managed Agents, and access to it has to be requested. The route is the company's Anthropic account team, so the engineer contacts them and asks for it.

A second case is common in larger companies. Another department may already belong to a Claude Console organization that has been granted access. An engineer who is a member of that organization doesn't file a new request. They sign in to the Claude Console at https://platform.claude.com, switch to the organization that has access, and then reload the page they were trying to read.